An engineer building a competitor-report tool wrote demanding checks: every figure quantified, every link fetched. He suspects the agent needs more than a few attempts to clear them all and wants to control how many rounds it gets.

With Outcomes in Claude Managed Agents (beta `managed-agents-2026-04-01`), a grader agent evaluates each draft against a rubric and the writer agent revises, up to a cap. That cap is `max_iterations` on the `user.define_outcome` event. Left out, it defaults to 3, and the highest allowed value is 20.

```python
{
    "type": "user.define_outcome",
    "description": "Write a competitor report.",
    "rubric": {"type": "text", "content": "Fetch every cited URL and confirm each quote appears."},
    "max_iterations": 5,
}
```

The Claude Cookbook research-brief example uses 5 because its rubric is strict and the writer needs room. A higher cap does not help if the grader keeps reporting the same kind of issue on every pass.